**Inventory of secrets and certificates for a Claude Enterprise MCP tunnel**

*Filling in our credentials spreadsheet. What does a tunnel use, and how long does each item last?*

Assuming the setup component of the tunnel stack creates the certificates, a Claude Enterprise MCP tunnel needs four rows:

- **Connect token:** 90, 180, or 365 days. It lets a tunnel client connect and receive the tunnel's requests.
- **Setup token:** 1 or 7 days. It lets the setup component add, view, and revoke the tunnel's certificate authorities.
- **Server certificate:** 90 days. It identifies your proxy to Anthropic.
- **Certificate authority (CA):** 5 years. It signs the server certificate.

An Owner or Primary Owner selects the two token lifetimes in claude.ai. If you supply your own certificates, there is no setup token and the upkeep differs.